An open-source contributor has a script containing her account email and a User-Agent setting. She wants Claude Code to stage it and mention it in a long commit message, and worries that the filename alone will block the commit.

Claude Code's privacy mod reads scripts named on a shell line, but it takes git commands out first. The removed part runs from a first word `git`, after any `VAR=value` assignments, to the next `&`, `|`, `;` or newline, with whole quotes and a heredoc to its closing word. So `git add fetch.py` and a multi-line commit message aren't refused for what the script holds. A gh command is removed the same way, so a pull request body may name a script.

A non-git heredoc such as `bash <<EOF` stays searched. Spellings like `"git"`, `(git`, `env X=1 git` and `git.exe` are read like any other line.